**Help desk troubleshooting: "Claude doesn't do what I expected with our tools"**

These entries are for support staff in a Claude Enterprise organization. Each ticket is resolved by identifying the feature that the employee needs.

**Ticket: "I have to look through several company systems to find one answer."**
*Diagnosis:* The employee wants one search over organizational data.
*Resolution:* Direct them to Enterprise Search, the feature for searching across an organization's connected data sources without leaving Claude. It covers connected sources, so check whether the system holding the answer has been connected.

**Ticket: "Claude can read information from our tool, but I want it to do something in the tool."**
*Diagnosis:* The request is about action, which differs from read access.
*Resolution:* A connector links Claude to an external tool. The kind that lets Claude take actions there, and not just read data, is called an Interactive Connector. Find out whether one is available for the tool in question.

**Ticket: "How do we get Claude into Slack?"**
*Diagnosis:* The team wants Claude present where it already talks.
*Resolution:* Use Claude Tag, which is the way to bring Claude into Slack.

For quick triage, listen for the verb in the request. A request to find something across company data points to Enterprise Search, a request to act in an outside tool points to Interactive Connectors, and a request to have Claude in Slack points to Claude Tag.